Managed Agents sessions on Claude Models on Google Cloud (Anthropic managed) have their access checked once, at creation, and not while they run. Revoking the identity's access afterward therefore leaves a running session going. Ending one takes two steps. First, send the session a `user.interrupt` event by itself, with no other event alongside it. Second, wait for the session to become `idle`, at which point it can be archived or deleted.